Attestation comments in claude.ai Security posture come from a question that the page can ask when someone attests, that is, records how the organization stands on a control. An answer is sometimes required. The page stores the answer with the attestation as its comment, with a limit of 2,000 characters. None of this text is available through the Compliance API. Activity Feed activities omit the comment and give no sign that one exists, and the current-results endpoint returns no comments.